Hana, the only developer at a small language school, has nobody to argue designs with. Faced with several workable plans, she wants a reasoned opinion while keeping the final choice for herself.

Phase 4 (Architecture Design) of the Feature Development Plugin's `/feature-dev` workflow ends that way. After the `code-architect` agents, each designing with a different focus, produce their approaches, Claude reviews all of them and forms an opinion on which fits the task best. It presents a comparison with trade-offs and a recommendation, then asks the user which approach they prefer. The README of this plugin in Anthropic's `claude-plugins-official` repository lists pros and cons for three approaches in its example and closes:

```
Recommendation: Approach 3 - gives you clean boundaries without
excessive refactoring, and fits your existing architecture well.

Which approach would you like to use?
```

Hana answers with her pick.